A food bank's volunteer roster copies login details into a table where the "address confirmed" column defaults to yes and changes only when the login says no. After weeks of Claude account logins, not one volunteer is marked unconfirmed.

The no never arrives. In an ID token from signing in with Claude (a Beta Service on Claude Platform), `email_verified` is either `true` or absent, never `false`. At sign-in, an absent claim has to be treated as unverified. The claim also needs the `email` scope.

The roster should flip its default and record yes only on an explicit `true`. In Python, with `claims` holding the validated sign-in ID token's claims:

```python
confirmed = claims.get("email_verified") is True
```

This test suits sign-in only. An ID token from a refresh never includes `email_verified`, and its absence there says nothing about the address.